**Knowing which fix reduced thinking drops**

A team that repairs two history-editing bugs in a single change and sees fewer dropped `thinking` blocks cannot tell how much each repair contributed. Rolling back just one of them is not possible either. Bundled fixes are a failure mode in Claude API preserved-thinking migrations for these reasons. Keep every diff to one cause of prefix mismatch and re-measure before starting on the next.